A secondary school chemistry teacher, Owen, asked Claude for practice questions on a unit that has since been dropped from his course. That one chat keeps catching his eye when he looks for current work, and he wants it gone without touching anything else.

In the Claude app, a single conversation is deleted from inside the conversation itself. Owen follows three steps:

1. He navigates to the conversation with the old practice questions.
2. He clicks the conversation's name at the top of the screen.
3. He selects "Delete" from the options that appear.

The same set of options also includes "Rename", so Owen checks that he is choosing "Delete". Because he is removing only one chat, he does not need the selection boxes in Recents that are used for deleting several conversations at once.